An on-call engineer at a logistics firm keeps getting the same vague message from staff: "Claude can't reach our tool." He wants his alerting script to sort failed sign-ins by cause.

He can read `error_type` on the `mcp_server_managed_auth_token_exchanged` activity from the Compliance API (`GET /v1/compliance/activities`). That activity reports attempts to get an MCP server access token through enterprise managed authorization (auto-connect). When `outcome` is "failure", `error_type` gives a short classification of why. New values may be added over time, so his Python code treats anything unrecognized as a generic failure:

```python
KNOWN = {
    "authorization_server_rejected",
    "authorization_server_unavailable",
    "identity_provider_rejected",
    "sso_session_invalid",
    "sso_connection_unsupported",
    "connector_scope_not_granted",
    "identity_assertion_refused",
}

def classify(activity):
    error_type = activity.get("error_type")
    return error_type if error_type in KNOWN else "generic failure"
```